Full policies for all seven roles in an Enterprise Frontier Safeguards (EFS) customer-held Amazon S3 bucket setup are visible before anything is created in AWS. A platform engineer who wants to study them can open the review-only CloudFormation template or Terraform file in Anthropic's documentation. Reading is the only safe use. Anthropic's real AWS organization ID has been swapped for `o-xxxxxxxxxx` in these copies, so they must never be deployed, and a setup produced from them won't pass **Test setup**.